A monitoring check for a travel-booking chatbot raises an alert whenever the first event of a streamed Claude API reply names a model other than the one requested. It fires on some replies, and the developer suspects a misconfigured request.

The chatbot uses server-side fallback, a beta (header `server-side-fallback-2026-07-01`) that retries a refused request on a second model, the fallback model, within the same call. With this feature, `message_start` can name either model. It already names the fallback model in two situations: after a refusal that came before any output, and with sticky routing.

The check should therefore accept a fallback model in the first event. In the Python SDK he should read `event.message.model` at `message_start` rather than assume the requested model, then update the value from `block.to.model` whenever a `content_block_start` event carries a `fallback` block.